Role, expertise, activity and organizational relationship are four ways to look for a person inside a company. Employee search and activity signals are the means used for lookups along those lines by one agent in the Glean plugin for Claude. In the plugin's list of agents, it goes by the name people-finder.